**Checklist items beyond your own request builder**

Before concluding that an application calling Claude models with preserved thinking needs no update, ask two more things. Does anything between the code and the Claude API rewrite requests? And, where the MCP connector is in use, has the tool list of every MCP server been pinned? Only with no rewriting, and with pinned lists where the connector applies, do the three append-only habits (unaltered assistant turns, fixed `system` and `tools`, updates appended at the end) mean there is nothing to change for the prefix check on thinking blocks.